**Q: I quit Claude Desktop, reopened it, and the built-in browser in my Code session was still logged in to a site. I thought quitting signed me out?**

Claude Desktop v20.10192.0 (2026-12-29) changed that for third-party (3P) deployments. In Code sessions on your computer, the built-in browser kept you signed in to websites after you quit Claude. It also shared those sign-ins with your tasks.

To stop this, set Keep cookies to Until quit. In HIPAA-ready organizations, Until quit remained the default, so users there didn't get the lasting sign-ins by default.